To save disk space, the developer of a sheet-music practice app plans to discard local copies of scanned scores after uploading them for Claude, then fetch them back whenever a user wants the original.

That plan doesn't work with Claude Platform's Files API. The Python SDK has `client.files.download(file_id)`, but it only downloads files created by the code execution tool or by skills. User-uploaded files cannot be downloaded, so the app must keep its own copy of every score and use the file ID just for referencing the scan in Messages API requests.

Downloading does fit generated output, such as a practice log that the code execution tool created:

```python
import anthropic

client = anthropic.Anthropic()

file_content = client.files.download("file_011CNha8iCJcU1wXNR6q4V8w")
file_content.write_to_file("practice_log.txt")
```

The Files API is out of beta and needs SDK 0.124.0 or later, with no beta header. Amazon Bedrock and Google Vertex AI don't support it.